**AI answers: trustworthy, yes or no?**

Claude Academy's 5-minute video "Can you trust what AI tells you?" argues that yes-or-no is the wrong shape for this question, and asks you to trade it for something more nuanced. It makes the case with a doctor. Most people would accept a doctor's advice to eat more carrots without question, yet would probably want a second opinion before surgery. The doctor is the same person in both cases, and neither a flat "yes" nor a flat "no" describes how much you trust them. The video says trust in AI works the same way.